A junior developer's offboarding script fails on the line that takes a person off a team. He passed both IDs in a row, team first, following their order in the URL.

The Anthropic Python SDK's nested beta organization methods use another convention. When a method takes two IDs, the child resource's ID is positional and the parent's ID is keyword-only, which the `*` marks in a signature such as `remove(user_id, *, workspace_id)`.

```python
client.beta.organization.workspaces.members.remove(user_id, workspace_id=workspace_id)
client.beta.organization.service_accounts.workspaces.remove(
    workspace_id, service_account_id=service_account_id
)
```

A workspace is the parent in the first call and the child in the second, so `workspace_id` changes position. The `list` and `add` methods differ, since they take the parent ID as their positional argument:

```python
client.beta.organization.workspaces.members.list(workspace_id)
```